`anthropic.Anthropic()`, constructed with no arguments, is the default client that the Python SDK uses for Claude Admin API calls. It picks up an Admin API key from the `ANTHROPIC_API_KEY` environment variable. The Admin API manages an organization's members, workspaces, invites and API keys, and its endpoints sit under `client.organization`. A first call such as `client.organization.retrieve()` returns the organization, including its `id` and `name`.

```python
client = anthropic.Anthropic()

organization = client.organization.retrieve()

print(f"id: {organization.id}")
print(f"name: {organization.name}")
```